**How to Start Using Claude in Slack**

Claude in Slack is the app that places Anthropic's Claude inside a Slack workspace. It became available on October 1, 2025 through the Slack Marketplace, for teams on paid Slack plans.

**Step 1: Get the app approved.** A workspace administrator has to approve the Claude app for the organization first. Individual users cannot authenticate until that approval is in place.

**Step 2: Sign in.** After approval, each user authenticates with an existing Claude account.

**Step 3: Choose a way to reach Claude.** There are three of them: direct messages, the AI assistant panel and thread participation.

- To get one-on-one help with research, writing or analysis, open a direct message with @Claude. The conversation is private.
- To consult Claude while a discussion continues around you, click the Claude icon in Slack's AI assistant header. The icon is reachable from any channel, and the panel it opens lets you work with Claude without interrupting the conversations under way.
- To bring Claude into a discussion, mention @Claude in the thread. This works in any thread.

**Step 4: Check a thread draft before posting it.** When mentioned in a thread, Claude uses the conversation context to draft a response. You can review that draft before you share it.